A platform engineer at a retailer keeps a strict list of request headers that her Azure API Management gateway accepts and passes on. She is about to send the Claude Office add-in's Microsoft Foundry traffic through it and wants the list right before colleagues open Word on Monday.

On the Foundry direct path routed through a gateway with the manifest parameter `azure_base_url`, the add-in also sends the `anthropic-beta` header. With keyless sign-in, where each user presents a Microsoft Entra ID token, it sends the `authorization` header too.

Two changes follow. First, the gateway's CORS preflight, the OPTIONS check that the browser makes before a cross-origin request, must allow both headers in `Access-Control-Allow-Headers`. The `*` wildcard does not cover `Authorization`, so she lists it by name. Second, the gateway must forward `anthropic-beta` to Foundry.